A startup CTO hears the same argument at every planning meeting: one side wants to ship quickly with AI coding agents, and the other side says careful work takes time. He wonders whether any vendor has built its product around that very tension.

Qodo, which builds code review and testing tools on Claude, described its purpose in those terms. Avishay Bikowsky, Product Manager at Qodo, said the company's core goal was "to eliminate the speed-quality tradeoff in software development." He explained that as agentic coding tools became increasingly popular, Qodo saw a growing risk: much of that code "wasn't being properly reviewed, tested, or aligned with architectural standards." Qodo was not only trying to accelerate development, he said; it wanted AI to help teams "move fast and ship reliable, production-grade software."